**Asking your own question about a pull request**

To have a Claude model answer a question of your own about a pull request, you need to record two things: the question and the answers the model may choose from. Claude Approvals takes the first from the `prompt` key and the second from the `outputs` key. Both keys go in a file called `def.yml`, kept in a folder of the form `.claude/classifiers/<name>/` on the repository's default branch. That folder is a custom classifier. The feature is part of the Claude Approvals public beta for organizations on Team and Enterprise plans.